**Five terms for engineers putting Claude's output in front of users**

**Streaming.** A Claude API feature that lets the model begin sending its response before the full output is finished. Users see text arrive in real time, which improves how responsive an application feels, and the application can update its interface or do other work in parallel.

**Server-sent events.** The transport behind Messages API streaming. A streamed response is delivered incrementally as server-sent events, so the client receives a series of pieces and does not wait for one complete body.

**Delta.** One increment of a streamed response. Deltas come in more than one kind: a Messages API stream can include text deltas, tool use deltas and extended thinking deltas. A client written as if every piece were display text overlooks two of those three kinds.

**Time to first token (TTFT).** The interval between sending a prompt and the model generating the first token of its response. This is the latency measure that matters most when streaming is in use and the aim is a responsive experience.

**Hallucination reduction.** Work aimed at the reliability of what Claude says, as distinct from how quickly the words appear. Three approaches are available and can be used together: allow Claude to be uncertain, ground its responses in direct quotes, and verify its claims with citations. The third is a checking step. For instance, if an answer about a lease states a notice period, a citation gives the developer or the reader something to verify that claim against.

The first four terms describe delivery, meaning when and in what pieces a response reaches the user. The fifth describes content. A feature that streams answers drawn from documents usually has requirements in both groups.